**Q: I've got the ID of one email filter in a Zoom mailbox. How do I look at just that one, and how would I get rid of it later?**

Put the ID into the filter's own path. In the Zoom Mail API, as inventoried in the Zoom plugin's rest-api skill (anthropics/knowledge-work-plugins), a single email filter is addressed at `/emails/mailboxes/{email}/settings/filters/{filterId}`.

```
GET    /emails/mailboxes/{email}/settings/filters/{filterId}
DELETE /emails/mailboxes/{email}/settings/filters/{filterId}
```

Sending `GET` retrieves the specified filter; its operation ID is `get_email_filter`. Sending `DELETE` removes the specified filter; its operation ID is `delete_email_filter`. Those are the only two methods that the inventory lists for this path. Requests go to the base URL `https://api.zoom.us/v2`, and the exact scopes for each operation should be checked on its Zoom API Hub page.